In a code-review assistant, a user watches the agent dig through the wrong file and wants a "stop and do this instead" button. So far the developer's only answer has been to abandon the session and start over.

Claude Managed Agents (beta) can halt a running agent with a `user.interrupt` event. A `user.message` event after it supplies the new direction. Both fit in the `events` list of a single call, interrupt first. In Python:

```python
client.beta.sessions.events.send(
    session.id,
    events=[
        {"type": "user.interrupt"},
        {
            "type": "user.message",
            "content": [
                {
                    "type": "text",
                    "text": "Instead, focus on fixing the bug in line 42.",
                },
            ],
        },
    ],
)
```

The interrupt event needs only its `type`. Work continues in the same session, and the message that follows the interrupt begins the agent's next turn.